# Worked example: one session in Claude Code 2.1.83

A developer is comparing two screenshots of a page layout in Claude Code 2.1.83. The session uses three features that this version introduced.

She starts typing a prompt and pastes the first screenshot partway through the sentence. Claude Code inserts a chip of the form `[Image #N]` at the cursor. After a few more words she pastes the second screenshot, and the prompt reads:

```text
Compare the header in [Image #1] with the header in [Image #2]
```

The chips let her refer to each image by its position in the prompt. She then asks for the first screenshot to be copied into the project. That request is possible because 2.1.83 lets Claude reference the on-disk path of clipboard-pasted images for file operations.

Her setup also uses hooks, which run in response to named events. Version 2.1.83 added the `CwdChanged` and `FileChanged` events for reactive environment management, with direnv as the example use. She relies on these two events to keep her environment current as the work moves around the project.

Later she wants to find an earlier remark about the header. She presses `Ctrl+O` to enter transcript mode and then `/` to search. The `n` and `N` keys step her through the matches until she reaches the remark.